A graduate student's designed binders all score well in structure prediction, and her advisor wants to know whether a meaningless sequence would score just as well. The dossier template in binder-gauntlet, a skill in Anthropic's life-sciences GitHub repository for designing and checking de novo miniprotein binders, calls for controls to go through the identical protocol as the designs. Four kinds are listed in the binding-evidence section: one or more positive controls, given with name and provenance (the template's example is "chain B of PDB xxxx"); scrambles; an unrelated folded protein; and a decoy target. Each is reported with its numbers. Because the template places control numbers beside design numbers, the advisor can compare the student's designs directly with the scrambles and the positive control.